# Permission states as a state machine in Claude Managed Agents

A tool call in a Claude Managed Agents session arrives with an `evaluated_permission`. Anthropic's TypeScript reference custom tool loop treats that value as the initial state and lets later events replace it through a map named `states`.

**Transition 1: confirmation.** A `user.tool_confirmation` event identifies its call with `tool_use_id`, for custom, built-in and MCP calls equally, and carries a `result` of `"allow"` or `"deny"`. Only the first processed one counts:

```typescript
if (!states.has(event.tool_use_id)) states.set(event.tool_use_id, event.result);
```

Nothing in this line checks the sender. A script with use of an API key, a Claude API access token or a self-hosted worker's cloud credentials can approve its own call, so those credentials should stay beyond its reach. Where that is impossible, record the user's answer before sending it and run an `ask` call only if that record allows it.

**Transition 2: result.** A result overrides any earlier state with `"closed"`. The identifying field differs by event: `custom_tool_use_id` on `user.custom_tool_result`, `tool_use_id` on `agent.tool_result`, and `mcp_tool_use_id` on `agent.mcp_tool_result`.

**Output function.** The current state selects the step, where `confirm` asks the user and `run` executes the tool:

```typescript
function nextStep(call: ToolCall) {
  const state = states.get(call.id) ?? call.evaluated_permission;
  if (state === "ask") return confirm;
  if (call.type !== "agent.custom_tool_use" || state === "deny" || state === "closed") return;
  if (state === "allow") return run;
  return () => Promise.reject(new Error(`Not running ${call.id}: its permission is ${state}`));
}
```

The `"ask"` test comes first, so calls of every type can prompt the user. After it, non-custom calls get no step, and neither do denied or closed ones. Only an `agent.custom_tool_use` call in state `"allow"` is run by the client. A custom call with any other value is never run; its step rejects with the error shown.